The seasonal calendar in StockPilot's `forecasting` skill is a sanity check for outdoor-gear forecasts. In Mar–May, footwear, packs, rain shells and trekking poles are expected at 1.3–1.6× baseline. Jun–Aug is the peak quarter, with tents, sleeping, stoves and water filtration at 1.5–2.0×. Insulated apparel, optics and headlamps lift in Sep–Oct. Nov–Dec has the heaviest promos, and Jan–Feb has the lowest volume. Since a rolling mean lags a seasonal turn, the skill says to lean on Path B, the forecaster subagent, whenever the horizon crosses a season boundary.